The CTO of a fitness-coaching app wants customers to use the new agent from inside the app's own screens, and he asks whether the build session will produce that customer experience too.

It won't. Anthropic's launch-your-agent skill for Claude Code calls this the productized option, and in it the founder's own app owns the UX. His app is responsible for creating sessions and vaults per user (a vault holds credentials), streaming events, rendering outputs and surfacing tool confirmations. The skill's wording is "That's their build, not ours".

What he does get is the build sheet, the mapping of every primitive decision, which gives him the API map for that work. His app calls the Claude Managed Agents API with a session per user or per job, a vault per end user (`metadata.external_user_id`), and webhooks for completion.